Before shipping a Spanish flashcard generator, its author sketches a helper for failed Claude API calls. It would read the response headers, decide whether another try is worthwhile, and sleep for a suitable time.

The Anthropic Python SDK already makes both decisions. On whether to retry, it looks for an `x-should-retry` response header, whose value is `true` or `false`. When that header is present, it outranks the status code: a 5xx server error, normally retried, is left alone if the header reads `false`, and a status that is not normally retried gets another attempt if it reads `true`.

On how long to pause, the SDK waits for the time that the `retry-after` header gives. Otherwise it uses a short exponential backoff, meaning waits that grow from one attempt to the next. The author can drop the helper, keeping in mind that the default allows two retries.